# Questions and Answers: Plugin Ids and Marketplace Names in Claude Code

**What does the `@` in a plugin id mean?**
Claude Code identifies each plugin as `<name>@<origin>`. The origin reports where the plugin was found. It is either the name of a marketplace, which is a catalog that plugins are installed from, or one of four fixed words: `inline`, `skills-dir`, `synced`, or `builtin`.

**Where can I see these ids?**
Settings files use them, and `claude plugin list --json` prints them.

**May I name my marketplace `builtin` or `inline`?**
No. The four fixed origin words are reserved, so `inline`, `skills-dir`, `synced`, and `builtin` are all unavailable as marketplace names. An id ending in one of them therefore never refers to a marketplace.

**A plugin shows `@builtin`, and I never installed it. Where did it come from?**
It is part of Claude Code. You control built-in plugins from `/plugin`, where they can be enabled or disabled.

**Can every built-in plugin be disabled?**
Some cannot. The built-in guard is one example of a built-in plugin that you can't turn off.

**What happens when I add a marketplace of my own choosing?**
The `claude plugin marketplace add` command saves the marketplace to disk and also adds it to `extraKnownMarketplaces` in your user settings. Plugins that you install from it carry its name after the `@`. A plugin from a marketplace called `team-kit`, for instance, has an id ending in `@team-kit`.

**Why did my user settings change after that command?**
The new `extraKnownMarketplaces` entry is expected, because the command writes to both locations.